Letter case alone can sink a Workload Identity Federation exchange with Anthropic. A `sub` claim starting `repo:Acme-Corp/` fails a rule whose `subject_prefix` is `repo:acme-corp/*`, because that comparison is case-sensitive. Likewise, `audience` passes only when an `aud` element matches exactly. In these cases the JWT passes verification, yet the response is `401 authentication_error`. Decoding the JWT and checking its claims one at a time shows which one falls outside the federation rule's `match` block.